A bicycle-repair help bot should draw its answers from two manufacturers' sites. Its developer already permitted both hosts at the network level and now wants the agent's searches aimed at them.

Claude Managed Agents (beta) has two separate lists for this. The first is `allowed_hosts` on the cloud environment, the sandbox configuration. With `limited` networking it names reachable hosts and also applies to the `web_search` and `web_fetch` tools:

```json
{
  "type": "limited",
  "allowed_hosts": ["bikes.example.com", "gears.example.org"]
}
```

The second is `allowed_domains` on the `web_search` tool, spelled `allowedDomains` in the Java and PHP SDKs and `AllowedDomains` in C# and Go. Listing the sites there too makes `web_search` search those sites. The developer therefore enters `bikes.example.com` and `gears.example.org` in both places, keeping them in `allowed_hosts` and adding them to `allowed_domains`.